**Q: My plan is to knock out the easy experiments first, build momentum, and tackle the scary one later. That fits how the Bio-Research plugin's risk assessment skill orders things, doesn't it?**

It doesn't. The skill in Anthropic's Bio-Research plugin states the opposite as its key principle for go/no-go experiment design: "Cut right to the critical go/no-go experiment. Don't just start with easy stuff—the risk points aren't going away." A go/no-go experiment is the most direct test of a risky assumption, even a crude one, with results defined in advance for going ahead, pivoting or stopping. Your plan resembles a red flag that the skill calls the Ostrich Pattern, which is starting with low-risk work while avoiding the high-risk tests.